Selecting Anthropic organization users by several roles at once takes a single filter in Terraform, because the listed values are combined with OR: a user is included when their `role` equals any one of them. Supplying an empty list does not switch the filter off; it matches no users. The filter is the `roles` argument of `anthropic_organization_users`, a data source in the public beta Anthropic Terraform provider.

```hcl
data "anthropic_organization_users" "none" {
  roles = [] # matches nothing
}
```